One prompt string from Text Completions splits into structured arguments when it is ported to `client.messages.create()` for the `anthropic` Python SDK 1.x. Leading instruction text, meaning the text ahead of the first `HUMAN_PROMPT` marker, is passed as `system=`. Each `HUMAN_PROMPT` turn turns into a message with role `user` and each `AI_PROMPT` turn into one with role `assistant`, keeping the alternation. The simple form `f"{HUMAN_PROMPT} ...{AI_PROMPT}"` maps to `messages=[{"role": "user", "content": "..."}]`.